# Lecture notes: threads and evaluation inside a Managed Agents session

A Claude Managed Agents session has a primary thread, and it can open child threads when more agents take part. Webhooks (beta) report on both the threads and the evaluation of the session's outcome.

## Three thread events

- `session.thread_created`: a thread opened, either because the session's agent called an additional agent that is starting work, or because the session's advisor is being consulted.
- `session.thread_idled`: an agent taking part in a multiagent interaction is waiting for input.
- `session.thread_terminated`: a child thread was archived or exhausted its retries.

A workflow run triggers all three for each of its threads.

## Endings differ by kind of thread

| Thread | What happens when its work is over |
| --- | --- |
| Subagent | Goes `idle` |
| Advisor | Terminates when the consultation completes |
| Workflow run thread | Terminates when the server archives it, by the end of the run |
| Primary | Appears only as `session.status_terminated`, including when the whole session is archived |

Consider a session whose agent calls one subagent and consults its advisor once. Two `session.thread_created` events fire. The advisor's thread later terminates, while the subagent that completed its task sits in `idle`. Code that waits for two `session.thread_terminated` events as proof of completion is waiting for the wrong signal.

## Evaluation is reported per iteration

`session.outcome_evaluation_ended` fires when outcome evaluation for one iteration completes. Its scope is that single iteration, so a receiver should record it as a step and should not treat it as the end of the session.